**Which Security posture mismatches should go to Anthropic support?**

*I'd rather not open tickets for harmless ordering quirks in my daily Compliance API reconciliation.*

Two cases call for contacting support, once each, after the next run that reads the organization shows them again.

First, the attestation is present and your newest `attested`, `changed`, `renewed`, or `cleared` activity is newer than `attested_at`, with no other activity from almost the same time. If such a second activity exists, the result is Expected, because changes made nearly simultaneously can be stored in either order.

Second, the newest `attested`, `changed`, or `renewed` activity's `created_at` equals `attested_at` and `state` is `in_force`, yet the response `status` doesn't pair with the activity's value.